**Five misconceptions about async tools on the Claude Messages API**

Async tools let an application reply to a slow custom tool call immediately, so that Claude keeps working, and send the outcome later. Claude Opus 4.8 and newer models support them, with no beta header of their own.

**"The tool has to be declared as async."** Its definition doesn't change. The `tools` array lists the custom tool with its usual `name`, `description` and `input_schema`, and adds the wait tool, `{ "type": "wait_20261101", "name": "wait" }`, beside it. The result that the application sends is what makes a call async.

**"Every call to a slow tool is an async call."** The term applies per call. A call is async when its first result, the `tool_result` in the `user` message directly after the call, has `status: "running"`.

**"Writing 'still running' in `content` keeps the call open."** The `status` field does that. A block with `status: "running"` is a running result and leaves the call open. Any other `tool_result` block is a final result and ends the call, whatever its text says.

**"A late result is always the outcome."** A late result is any result sent for a call after its first one. When it has `status: "running"`, it is a progress update and the call stays open. Any other late result is final.

**"First, late, running and final are four stages in a row."** They answer two independent questions. First or late says when the result was sent. Running or final says what the result does to the call.

| | Running | Final |
| --- | --- | --- |
| First result | Makes the call async | Ends the call, which isn't async |
| Late result | Progress update | Ends the async call |